**Q: I assumed grading prompt outputs with plain code only works for narrow cases like syntax checks. Is it really that limited?**

No. A code grader, meaning a grader that evaluates model output programmatically with your own logic, can implement any programmatic check you can think of. Claude Academy's Claude with Amazon Bedrock course gives these common uses in prompt evaluation:

- checking the length of the output
- verifying that the output does or doesn't contain certain words
- validating syntax for JSON, Python or regex
- computing readability scores

Syntax validation is therefore just one item among several. The single requirement is that your code returns some measurable signal when it runs. If your check produces such a signal, it works as a code grader.